**Finance wants the agent to process withdrawals with no manual sign-off. Can the server's automatic evaluation stand in for a person there?**

No. In Claude Managed Agents (beta), every call to a tool that can move money should be approved by a person, and that covers withdrawals along with payments, transfers and payouts. Each tool has a permission policy that decides whether a call runs, is held or is evaluated, and for these tools the value is `always_ask`. Neither `auto`, where the server evaluates the call, nor `always_allow`, which runs it without approval, is appropriate. If the withdrawal tool is a custom tool, your own application is what executes it, so write the backend to wait until a person has approved that specific call before it runs anything.